The build fails on a science museum's kiosk software. Its C# developer wanted to save a visitor-made graph that Claude had generated, copied a lowercase method name from a colleague's Python snippet, and the compiler rejected it.

The graph was produced by the code execution tool and lives in the Files API, and each Anthropic SDK spells the download call in its own language's style:

| SDK | Call |
| --- | --- |
| C#, Go | `client.Files.Download()` |
| Java, Rust | `client.files().download()` |
| PHP | `$client->files->download()` |

For the kiosk, the fix is the capitalized form, `client.Files.Download()`. If the museum's Java ticketing service later fetches the same graph, it calls `files()` as a method first and then `download()`. Each form retrieves what `GET /v1/files/{file_id}/content` returns, and the file stays available until someone deletes it.